**YAML for Claude API resources: official tooling, or roll my own?**

Official tooling exists. Anthropic launched the `ant` CLI on April 8, 2026 as a command-line client for the Claude API, and versioning API resources in YAML files was one of the capabilities announced with it. A team that prefers to keep resource definitions as versioned files can look there before writing a custom script.

The launch named two further benefits. The `ant` CLI enabled faster interaction with the Claude API, and it integrated natively with Claude Code. Anthropic's CLI quickstart is the starting point for learning how to use it.